**Polling for Message Batch completion**

When an application has to find out whether a Message Batch has finished, it can ask the Claude API repeatedly about the same batch. Repeated requests are appropriate here because the operation is idempotent: further calls add no effect beyond the first. The request to repeat is `GET /v1/messages/batches/{message_batch_id}`, which the beta API reference calls Retrieve a Message Batch.